Priya, a regional sales lead, built a pipeline dashboard in Claude Cowork in July 2026. It still opens and still works, and her team still views it, but when she tries to rename a column she finds no way to change it where it stands. She wonders whether it is broken.

Nothing is wrong with it. Her dashboard is a live artifact, the name for any artifact made in Claude Cowork before August 19, 2026. Live artifacts remain in the **Artifacts** view and keep working, and Priya can still open and share hers. The one thing she can't do is edit it in place. To rename the column, she opens the dashboard, clicks "Share," and chooses to republish it as a new artifact, which she can then edit like any other artifact.